**Can the server shut down a repeat offender without me?**

*One agent on our self-hosted Claude Managed Agents server keeps doing risky things, and I can't always react quickly.*

Turn on automatic pause, an option in risk detection (Claude's daily review of agent sessions). With it on, the server pauses an agent when a check finds three or more high-risk sessions in 24 hours.

Read the findings for your agents before you enable it. A pause stops the agent's running sessions, and Claude can flag a session by mistake, so you want to know first what risk detection flags in your setup. A paused agent stays that way until an administrator resumes it.